A security analyst at a university is asked why students in one building cannot reach a research application. The cause could be a blocking rule, a forwarding rule or traffic shaping, so she needs to review the policies on the campus Palo Alto Networks firewall.

The Claude marketplace plugin PanOS MCP, which controls PA-Series firewalls and Panorama with AI, lists six tools for policies and profiles. Three concern security directly: get_security_rules, get_security_profiles and get_security_profile_groups. The other three are get_pbf_rules for PBF (policy-based forwarding) rules, get_dos_profiles for DoS (denial-of-service) profiles, and get_qos_rules for QoS (quality of service) rules.

For her question, get_security_rules is the name that matches a possible block, get_pbf_rules matches forwarding and get_qos_rules matches traffic shaping. The listing also states that PanOS MCP supports read-only inspection, which fits a review like hers.